Exponential backoff is the retry strategy for transient Compliance API failures, which arrive with status 502, 503, 504 or 529. A value of `false` in the `x-should-retry` header overrides it, and the request should then not be retried. The backoff rule also has exceptions for security posture errors, for a delete that was not run, and for temporary unavailability of local sessions, the ones running on users' machines.